Every quarter, an analyst named Deshawn hunts down last year's filing and the newest state bulletins before the reserve review can start. He has heard that Claude can fetch these during the review and wonders what that depends on.

In Claude Academy's reserve review workflow, Claude pulls prior filings and the latest state bulletins through an NAIC connector. That connector belongs to the organization: it is a custom remote MCP server that the company's own team hosts. The workflow assumes such a server already exists. An Owner adds it once under Organization settings > Connectors, and Deshawn connects it and turns it on from the + menu in his conversation. After that, a line in his Claude Cowork prompt does the job:

```
Pull the FY24 filing and any new bulletins from NAIC
```